Samir, a product manager at a furniture retailer, needs to locate the photos of one armchair among thousands of catalog images, then connect them to the matching assembly video. He asks whether the company's media service can do both jobs through Claude. The service is Cloudinary, and its connector in the Claude marketplace lists two search tools and two relation tools:

```
search-assets
visual-search-assets
create-asset-relations
delete-asset-relations
```

Finding assets is covered by two separate entries, `search-assets` and `visual-search-assets`. Linking is handled by a pair: `create-asset-relations` to set up relations between assets such as Samir's photos and video, and `delete-asset-relations` to remove them if the armchair's video is later replaced.